**URL mode flow in MCP elicitation**

The URL mode flow in the Model Context Protocol (MCP), specification 2026-07-28, runs as follows:

1. The client sends `tools/call` (id 1).
2. The server returns an `InputRequiredResult` with `elicitation/create` in URL mode and a `requestState` encoding the URL info.
3. The client obtains the user's consent and opens the URL in the browser.
4. The client retries `tools/call` (id 2) with the accept response and `requestState`.
5. The server reads the URL info from `requestState`, and may block until fulfilment or send another `InputRequiredResult`.
6. After the browser interaction completes, the server returns the result for id 2.